**Q: I've built the per-document agents from the Claude Cookbook LlamaIndex notebook. How can I confirm that a query went to the document I expected?**

Read the verbose trace. The "Multi-document agents" notebook (Python, published March 2, 2024, using Claude Opus 5.5) creates its top-level engine with `vector_index.as_query_engine(similarity_top_k=1, verbose=True)`, and each query's output opens with lines that identify the selected `ReActAgent`, the agent assigned to one city's document:

```
Retrieval entering Boston: ReActAgent
Retrieving from object ReActAgent with query Summarize about the sports teams in Boston
```

The first line names the agent, and the second shows the query handed to it. These lines settle any doubt about routing. One code comment in the notebook says "should use Seattle agent" above a question about Chicago, yet the trace reads "Retrieval entering Chicago: ReActAgent".